**How to make everyone use the same effort level in Claude Code**

Suppose an admin decides that every Claude Code user in the organization should work at `high` effort. On Claude Code 2.1.340 and later, the admin can enforce this from managed settings by writing the chosen level into `managed-settings.json`:

```json
{
  "lockedEffortLevel": "high"
}
```

Here `high` is only an example; the admin supplies whichever level the organization should use. According to Anthropic's Claude changelog entry of Dec 8, 2026, the key that applies this organization-wide lock is `lockedEffortLevel`.